# How to Take an MCP SEP Through Formal Review and the Vote

These steps follow SEP-3398 (accepted 2026-10-14), the Model Context Protocol's release cycle process. Formal reviews of a SEP, an MCP proposal, are held at regular Core Maintainer (CM) meetings during the review window, which opens six months before a release and closes at soft freeze, 2.5 months before it.

1. **Watch for the agenda.** Two weeks ahead of the meeting, release managers choose ready proposals with the CMs and publish the agenda with proposal links.
2. **Answer comments.** In the week before the meeting, reviewers comment asynchronously. Authors and sponsors reply and identify the questions that need discussion.
3. **Present.** The author, the Working Group lead, or the designated CM covers the proposal, the open questions, and any implementation feedback available.
4. **Open the vote.** The named maintainer sponsor starts a recorded vote of seven calendar days in the maintainer Discord server and links the record from the SEP PR. The record names the revision, the closing time, and the eligible voters. Those are the current CMs as recorded at opening, with Lead Maintainers included and emeritus members excluded.
5. **Let it run.** Voting lasts the full seven days; only emergency votes under hard freeze are shortened. A material change in that period sends the proposal back for review. If the vote cannot finish before the window closes, it moves to the next window, and a partial result does not count as acceptance.
6. **Count against all eligible voters.** Acceptance needs yes votes from more than half of them. Abstentions and absences are not approval, and a majority of attendees alone is not enough. A majority voting to reject means rejection; any other shortfall returns the proposal for revision or later review.
7. **Publish.** The outcome and required follow-up go on the SEP PR and in the queue.